# Troubleshooting: Archive Environment in the Claude API (beta)

This entry covers problems around `POST /v1/environments/{environment_id}/archive`, the beta Claude API endpoint that archives an environment, given its ID.

## The call returns HTTP 400

Parse the response body and read `error.details.error_code`. Two codes are listed specifically for this endpoint, and both arrive with status 400:

- `claude_code_key_creator_not_member`
- `organization_on_hold`

Because the two share a status, the HTTP code alone does not tell them apart. Log the `error_code` value so that you can see which one occurred.

## The failure matches neither code

Those two codes are not the full set of possible failures. Every Claude API method, including this one, can also return the general HTTP errors, so treat an unfamiliar status as one of those.

## New sessions can no longer be created from an environment

Find out whether someone archived it. Losing the ability to create new sessions is the intended result of archiving, not a malfunction.

## You are unsure which headers belong on the request

The endpoint accepts these headers, and each is marked optional:

| Header | Type |
|---|---|
| `anthropic-version` | string |
| `anthropic-beta` | array of AnthropicBeta values |
| `anthropic-workspace-id` | string |

Compare your request with the values in Anthropic's reference calls, which send `anthropic-version: 2026-10-21` and `anthropic-beta: managed-agents-2026-04-01`. Also check the URL itself: the ID goes in the path, before the final `/archive` segment, and the method must be `POST`.